ESC_ROUND is the escalation round of `/math-proof:siege`, the multi-agent skill in the math-proof plugin for Claude Code, and it defaults to 4. If the loop of rounds is still running when that round arrives, three things hold from then on: the cap on queries per wave rises, every worker is a `math-proof-worker-deep` sub-agent, and the plan brief carries its escalation clauses.